**My CLAUDE.md has a rule about how commits should be credited, and my Claude Code settings have an `attribution` entry that says something different. I assumed the settings file always wins. Does it?**

Not always. Claude Code tells Claude that your own instructions about attribution, such as a rule in CLAUDE.md or in memory, take precedence over the commit and pull request lines of the `attribution` setting. That setting is the one that customizes what Claude Code adds to git commits and pull request descriptions.

There is one exception: a line that is set in managed settings, the configuration your organization deploys. When the commit or PR line comes from there, your CLAUDE.md or memory rule isn't given that precedence.